**`BetaStorageCapacityReachedErrorDetails` (Claude API, beta)**

`BetaStorageCapacityReachedErrorDetails` is an error details object in the Claude API's External Storage beta, which covers buckets registered from an organization's own cloud account. It has two members:

```
error_code: "storage_capacity_reached"
field: string
```

The `error_code` is fixed to `storage_capacity_reached` and identifies the object. The `field` string names the request field at fault.